A maintainer named Lucía is reviewing a cleanup patch that does two things: it reworks the error handling in the main program, and it gives one step in the action's definition a more descriptive ID. She wants to know what each edit could break.

The patch is for claude-code-action, the repository of Claude Code Action, and its CLAUDE.md flags both spots. The catch block in `run.ts` uses `prepareCompleted` to distinguish prepare failures from execution failures. The tracking comment shows a different message for each kind, so Lucía checks that the reworked handler still makes that distinction.

The rename touches `action.yml`. Outputs there, such as `execution_file`, `branch_name` and `github_token`, reference `steps.run.outputs.*`, where `run` is the step ID. Renaming that step ID requires updating the outputs section too, so Lucía asks the author to change those references in the same patch.